# Questions and answers on configuring the Claude Code Base Action

The Claude Code Base Action (`anthropics/claude-code-base-action@beta`) is a GitHub Action for building custom workflows on top of Claude Code.

**Must settings be written inside the workflow file?**
No. The `settings` input takes inline JSON or a file path such as `settings: "path/to/settings.json"`. It supports every Claude Code settings option, including `model`, `env`, `permissions`, `hooks` and `includeCoAuthoredBy`.

**How can a tool be blocked?**
List it under `deny` in `permissions`, which also has an `allow` list:

```json
"permissions": {
  "allow": ["Bash", "Read"],
  "deny": ["WebFetch"]
}
```

**Can a command run before a tool executes?**
Yes. Under `hooks`, a `PreToolUse` entry pairs a `matcher` such as `"Bash"` with hooks of `"type": "command"`, each holding a `command`.

**What does workload identity federation involve?**
Federation exchanges the workflow's GitHub OIDC token for a short-lived access token. The rule ID (`fdrl_...`) goes in `anthropic_federation_rule_id` and requires the `id-token: write` permission. The organization UUID goes in `anthropic_organization_id`, and `anthropic_service_account_id` names the `svac_...` account that the federated token acts as. A `wrkspc_...` workspace ID goes in `anthropic_workspace_id`, and `anthropic_oidc_audience` sets the audience of the OIDC token request. Setting `anthropic_api_key` or `claude_code_oauth_token` as well prevents federation from being used.

**How does a workflow get structured results?**
Provide `--json-schema` in `claude_args`. The `structured_output` output then holds the structured fields as a JSON string.

**Can a conversation be continued?**
Yes. The `session_id` output is the Claude Code session ID, and it can be used with `--resume`.